**Q: My teammate and I disagree about whether the latest edit to our Agent Skill helped. She read it and likes it; I'm not convinced. What settles it?**

Evaluations settle it. They are the source of truth for measuring how effective an Agent Skill is. An evaluation pairs a request with a rubric of expected behaviors, such as extracting text from all pages of a PDF without missing any. Run yours on the edited Skill and compare the results against the baseline, which is Claude's performance without the Skill. One practical caveat applies: there is not currently a built-in way to run these evaluations. The two of you can build your own evaluation system to run them.